Emory University is named in Anthropic's case study on StudyFetch as one of the institutions collaborating with the company. At the time of the case study, StudyFetch was expanding its research initiatives through such collaborations, and Emory was piloting StudyFetch's Claude-powered software. The purpose of the pilot was to quantify and validate AI's impact on learning outcomes.